Hiding Claude's reasoning from a response does not make that reasoning free. A Claude API request that comes back with an empty thinking block is still charged for the work Claude did ahead of the answer. Whether a developer sees it or not, every part of Claude's thinking is paid for as output tokens.